By default, an MCP (Model Context Protocol) server added to Claude Code works only in the project where you added it. When you want it available in every project you open but not handed to teammates, register it so that it covers all your projects and belongs to you alone. For the hosted Claude Code documentation server the command is:

```bash
claude mcp add --scope user --transport http claude-code-docs https://code.claude.com/docs/mcp
```

That setting is called user scope, and the `--scope user` flag selects it.